**Plugins API availability**

The Plugins API is a beta part of the Claude API that includes endpoints such as List Plugin Marketplaces (`GET /v1/organizations/plugin_marketplaces`). Access is restricted to Claude Enterprise organizations. Two groups are excluded: Claude Platform organizations, also known as Claude Console organizations, and any organization that has HIPAA readiness enabled. An organization therefore needs to be on Claude Enterprise, with HIPAA readiness not enabled, to use it.